The numbers looked a hundred times too large. A developer at a museum audio-guide company had wired Claude spending into a board report, and a modest week appeared to cost a fortune.

The figures came from `/v1/organizations/cost_report`, the Cost API of the legacy Usage and Cost API. It returns service-level cost breakdowns for token usage, web search and code execution. Every cost is in USD, but it is reported as a decimal string in the lowest unit, cents. A value of `"2500"` therefore means $25, so the report has to parse the string and divide by 100. Only daily (`1d`) time buckets are available, which means a weekly total is built by adding days together.

This legacy API supports Claude Console organizations and requires Admin API credentials. New integrations should use the Usage and Cost Analytics API, which is in beta.